# How to select a 1M-context variant in Claude Code

Opus 4.6 and Sonnet 4.6 use the 1 million token context window only when you select their `[1m]` variant. These steps select one by name.

**1. Confirm access.** Opus 4.6 with 1M context is part of the subscription on Max, Ultra, Enterprise, and Team plans, for Team Standard and Team Premium seats alike. Pro subscribers need usage credits for it. Sonnet 4.6 with 1M context takes usage credits on all subscription plans.

**2. Append the suffix to a full model name.** At the Claude Code prompt, run one of these:

```text
/model claude-opus-4-6[1m]
/model claude-sonnet-4-6[1m]
```

**3. Or append it to an alias.** An alias is a short name, such as `opus`, that stands for a model version:

```text
/model opus[1m]
```

The suffix attaches to whichever model the alias resolves to, which is not necessarily Opus 4.6. It has no effect when `opus` already resolves to Opus 4.7 or later, since those versions have a native 1M window. To get Opus 4.6 specifically, use the full name from step 2.

**4. For Sonnet 4.6 on Pro, Max, or Ultra, choose the model at launch.** Start the session from your shell:

```bash
claude --model 'claude-sonnet-4-6[1m]'
```

**5. Verify.** Run `/status` in the session to see which model is active.